# Decision guide: which senior MCP role can you aim for?

Contributors to the Model Context Protocol (MCP) project who want more responsibility can check the three roles below against their current standing.

**You are a Member and care about community conduct: consider Community Moderator.** The role needs Member status and no additional minimum time. It calls for composure, good judgment, discretion, fairness and a working knowledge of the Code of Conduct. A single Core Maintainer or Lead Maintainer both sponsors and approves you. Because it is a parallel track, you can hold it next to any other role. It is not a required step toward technical advancement, although moderation work does count toward every role.

**You have been a Maintainer, or in equivalent standing, for at least six months: Core Maintainer is possible, by invitation.** You must have shown judgment on project-wide decisions and be trusted across organizations. Either a majority of Core Maintainers nominates you and the Lead Maintainers approve, or the Lead Maintainers appoint you directly; they also decide removals. Keep in mind that the group is held small and prefers delegating to Maintainers, working group leads (WG Leads) and interest group facilitators (IG Facilitators) over expanding. Its evaluation of candidates asks whether the group mirrors the range of MCP adoption, enterprise adopters with production deployments included.

**You are interested in Lead Maintainer: there is no advancement path.** This is the founding role and is held for life. Lead Maintainers carry all Core Maintainer duties and privileges and add the powers of veto, appointing and removing Core Maintainers, and acting alone.